**Q: I'd guess the Claude Code team had to accept a higher revert rate when it started merging more code. Did it?**

No, according to Anthropic's "The path to an AI-native SDLC" (December 17, 2026). The Claude Code team's target was for most pull requests (PRs) to merge with at most one person involved, counting the author, without an increase in reverts or incidents. The authors report that from June to September, merged PRs to the Claude Code codebase more than doubled, while the share that had to be reverted fell by more than 40%. They offer the target as an example of a measurable goal that covers both speed and quality.